Out of the box, every ID token that Anthropic sends to an app through the Sign in with Claude beta is signed with the same algorithm, and it stays that way until the app is switched in the Claude Console. That starting algorithm is ES256. The only alternative is RS256, so a library that verifies these tokens will meet one of those two values in the header's `alg` field.